A failed scheduled review should leave one clear log line and then halt. In the Claude Cookbook's scheduled repository reviewer (Claude Agent SDK, Python), that line begins with `REVIEW-CYCLE-INCOMPLETE` and carries the stage, the subtype, the terminal reason and the cost, after which a bare `raise` prevents any success line. Failures with no terminal result, such as a CLI process killed mid-run or a connection that never opens, raise a different exception type and print no such line. The typed catch is `except ResultError as exc:`.

```python
cost = (exc.data or {}).get("total_cost_usd")
cost_str = f"{cost:.4f}" if isinstance(cost, (int, float)) else "n/a"
print(
    f"REVIEW-CYCLE-INCOMPLETE stage=run-2 subtype={exc.subtype} "
    f"reason={exc.terminal_reason} cost_usd={cost_str}"
)
raise
```